Thinking tokens accounted for the difference between levels in Anthropic's effort sweep on Claude Opus 5.5. Effort is the Claude API setting that controls how many tokens go into a response. In three runs, the visible reply stayed at about 400–480 tokens from `low` through `max`, because the prompt itself set the length by asking for a recommendation in under 200 words.